The claude-api skill bundles `{lang}/claude-api/sdk-upgrade.md`, with `{lang}` replaced by an SDK language, as the executable form of an Anthropic SDK major-version upgrade guide. It ranks below the guide in the SDK's GitHub repository: wherever the two conflict, the repository's guide takes precedence. For the Python SDK's move from 0.x to 1.x, this means `MIGRATION.md` in `anthropics/anthropic-sdk-python` overrides the bundled instructions.